**I'm new to this skill. How can I see what an asset-comps run missed or couldn't find?**

Two places record that in the asset-comps skill from Anthropic's anthropics/life-sciences repository. The first is the `coverage` object in `findings.json`, the Phase 2 research file. It counts how many level 1 and level 2 competitors were researched against their totals and lists `gaps`. The schema's example shows:

```json
"coverage": {
  "level_1_researched": 5,
  "level_1_total": 5,
  "level_2_researched": 8,
  "level_2_total": 10,
  "gaps": ["drug X - missing efficacy data"]
}
```

The second is `anomaly_flags`, a list that appears in both `enumeration.json`, the Phase 1 list of competitors, and `findings.json`. Its entries record what failed or couldn't be found, and why it matters.